**My container for a self-hosted Claude Managed Agents sandbox runs as root, and nothing has complained. That means it passed some check, right?**

No check took place. Anthropic neither inspects nor verifies the image behind a self-hosted sandbox in Managed Agents (beta), so the absence of an error says nothing about its safety. The quality of the image and the hardening of its runtime are your job.

Start with these practices:

- Run as a non-root user, which addresses your current setup.
- Drop the Linux capabilities that the sandbox doesn't need.
- Make the root filesystem read-only.

Pay attention to what goes into the build, too. If a supply-chain compromise gets into your image, Anthropic can't detect it from its side.